An application that embeds the commerce-agents shopping agent, handles each turn only after it has finished, and already builds on the Claude Agent SDK's loop fits one runtime in particular. The shopping agent also runs on the Messages API and on Managed Agents, but for a host of that kind the package's own README points to the Agent SDK runtime, `shopping_agent_sdk`, located in `shopping-agent/runtime-agent-sdk` of `anthropics/commerce-agents`.